`permissions.webFetchAllowRulesSkipAsk` and `sandbox.allowManagedExcludedCommandsOnly` are managed settings that Claude Code added in version 2.1.345. With `permissions.webFetchAllowRulesSkipAsk`, Claude fetches the sites that are allowed without asking first, even when a rule makes it ask about every other site. With `sandbox.allowManagedExcludedCommandsOnly`, admins are the only people who can exclude commands from the sandbox.